At a district meeting, an instructional coach is asked whether a good AI-generated lesson is one that teaches well or one that teachers will actually pick up and use. He suspects it has to be both and wants a published standard that says so.

The evals README in Anthropic's k12-teacher-skills repository frames it that way. Its rubrics, co-developed with Learning Commons, sort every criterion into four buckets called P/R/O/M: Pedagogy, Rigor, Output/Formatting and Model Scaffolding. The README says these buckets reflect two paired goals. The first is **quality**: "does the output reflect strong pedagogy and appropriate rigor?" The second is **usability**: "is the output formatted and scaffolded in a way that a real teacher can actually use it?"

The coach can bring both questions to the meeting and review each lesson against the two together.